# Four mistaken assumptions about Azure Key Vault and Claude CMEK

CMEK stands for customer-managed encryption key. Each assumption below concerns using an Azure Key Vault key with Claude.

**"Tagging an existing key just appends a tag."** The preparation command does more:

```bash
az keyvault key set-attributes \
  --vault-name <your-vault-name> \
  --name <your-key-name> \
  --ops wrapKey unwrapKey \
  --tags anthropic-org-<ORGANIZATION_UUID>=true
```

Run in the Azure CLI or Cloud Shell, it overwrites the tags of the key's current version and confines the key to `wrapKey` and `unwrapKey`. A tag such as `team=platform` survives only if it is listed in `--tags` next to the organization tag. `<ORGANIZATION_UUID>` is the lowercase Anthropic organization ID.

**"The Claude Console is the only way in on Claude Platform."** The Admin API can script both adding the key and attaching it to a workspace. The Console is one of two options.

**"No Encryption keys section means there is nowhere to add a key."** On Claude Platform, **Encryption keys** is part of the Console's Data retention page. When it isn't shown, select **Organization** in the dropdown menu at the top. The sequence from there is **Add key**, a **Display name**, **Azure Key Vault**, and **Continue**.

**"Claude Enterprise uses the same screen."** Its **Encryption keys** section is in claude.ai, on the **Data and privacy** page under **Organization settings**. The opening dialog also differs. After **Add key**, a **Display name**, and **Azure Key Vault**, the administrator must check a box confirming that they have read the CMEK documentation before clicking **Continue**. Adding the key on Claude Enterprise can't be undone.